**Worked example: a customer story from request to audit**

Suppose an editor receives a one-line request for a story about a customer's results. The editor uses Content Writer Skills - Automations.app, a Claude marketplace plugin whose listing says its 16 Agent Skills span research briefs, article outlines, original blog drafts, tutorials, product and landing copy, case studies and evidence checks, along with substantive editing, SEO rewrites, repurposing, editorial calendars, accessibility, localization and content updates. In this example the editor chooses three of those skills and the order in which to use them.

**Step 1: define the piece.** The request goes to `content-brief-builder`, which the listing describes as converting a content request into an editorial brief. That brief states who the audience is, the objective, the constraints, the source needs, the conversion intent and acceptance criteria that are measurable.

**Step 2: draft the story.** Next comes `content-case-study-writer`, whose job is drafting evidence-backed customer stories. Four features appear in its description: permission-aware quotes, before/after scope, attribution and transparent limitations.

**Step 3: audit the draft.** The editor then applies `content-fact-check`, which audits a draft's claims, citations, calculations, quotations and scope. Imagine that the story includes an improvement figure with nothing cited to support it. The skill is described as flagging such an unsupported assertion, and it does not invent the missing evidence. It also does not silently approve publication.

Steps 2 and 3 overlap on two points. Quotes and scope are things the case study skill writes into a story, and quotations and scope are on the list of things the fact-check skill audits.